**Just installed Claude Code and a command I read about isn't there. Broken install?**

Probably not. Claude Code turns some features on through feature flags, which are switches it fetches from Anthropic. A feature that depends on one is called flag-gated, and it can be missing in the very first session after you install Claude Code. Examples of features that need the flag fetch include `/skill-doctor`, `/eval-builder`, and computer use from the CLI.

When Claude Code fetches its flags during that first session, it saves them on the machine, and you have the feature the next time you start Claude Code there. Some sessions skip the fetch entirely, for example when `CLAUDE_CODE_DISABLE_FEATURE_FLAGS` is set to turn fetching off or when you use a Claude apps gateway session.